`NewToolResultBlock` and `NewUserMessage`, both in the `anthropic` package of the Anthropic Go SDK, carry tool output back to Claude. The first takes three arguments, `id`, `content` and `isError`, and builds a `tool_result` block; the `id` is the tool call's `block.ID`. The second is variadic and wraps any number of blocks as one user turn, so all results from a response travel together.

```go
toolResults := []anthropic.ContentBlockParamUnion{
    anthropic.NewToolResultBlock(block.ID, "5", false),
}
messages = append(messages, anthropic.NewUserMessage(toolResults...))
```